Eno Reyes, CTO and Co-Founder of Factory, called the Claude 3 model family "best-in-class for agentic engineering tasks" in Anthropic's case study on his company. He said Claude 3 Opus outperformed comparable models "by a fair margin" across a variety of software engineering benchmarks that Factory had developed internally. Of Claude 3 Haiku, he said it delivered "the most impressive combination of performance and speed in its class."